# Decision guide: why won't this Claude Code slash command run?

A slash command is a command typed as `/<name>` in Claude Code. When one refuses to run, its message sorts the cause into one of the branches below.

**Does Claude Code recognize the name?** If you see `Unknown command: /<name>`, it doesn't. A `Did you mean` suggestion sometimes follows, but not always.

**Is something about your setup excluding it?**

| Message | What to look at |
| :- | :- |
| `/<name> needs a Claude subscription` | The account and how you authenticated |
| `/<name> isn't available with <provider>` | The provider named |
| `/<name> isn't available while <VARIABLE> is set` | The environment variable named |

**Has a setting turned it off?** The `disableBundledSkills` setting can disable both skills and workflows. It identifies itself in the error: `Skill "<name>" is disabled via disableBundledSkills` or `Workflow "<name>" is disabled via disableBundledSkills`.

**Is the command `/big-bets`?** This command finds high-value work and has requirements of its own. Check them in turn:

1. Auto mode is required. Without it, the message is `/big-bets needs auto mode`.
2. The plan must be Max, Ultra, or Enterprise, or you must hold a Premium Team seat. Standard seats are excluded, as `/big-bets isn't available on Standard seats` says.
3. An admin may have to enable it, which shows as `Ask your admin to turn on /big-bets`.
4. The organization may block it with `Your organization doesn’t allow this upload`.

These messages apply in the CLI, the Desktop app, and cloud sessions, since all three wrap the same Claude Code CLI.